# Errata for an older cheat sheet, now that we use Claude Opus 5.6

The cheat sheet pinned in our team wiki predates `claude-opus-5-6`. Four entries need correcting.

**Entry 1, "1M tokens ≈ 750k words."** That figure belongs to models before Claude Opus 4.7, which introduced the current tokenizer. On it, 1M tokens is about 555k words, or 2.5M Unicode characters. A 700,000-word corpus looked like roughly 930k tokens under the old ratio. It is closer to 1.26M now, which overflows the 1M-token context window of Claude Opus 5.6.

**Entry 2, "For very long output, send a batch with the 300k header."** The `output-300k-2026-03-24` beta header raises output to as much as 300k tokens on the Message Batches API, but only for these models: Claude Opus 5.5, Opus 5, Opus 4.8, Opus 4.7, Opus 4.6, Sonnet 5.5, Sonnet 5, Sonnet 4.6 and Haiku 5.5. Claude Opus 5.6 is absent, as are Sonnet 5.6 and Fable 5.2. The stated maximum for Opus 5.6 is 128K output tokens on the synchronous Messages API.

**Entry 3, "Tune reasoning with `budget_tokens`."** That is extended thinking, the manual mode found on earlier models. Claude Opus 5.6, Sonnet 5.6 and Fable 5.2 have adaptive thinking always on, where the model decides how much to think and effort steers it. Claude Haiku 5.5 is adaptive as well but is not marked always on.

**Entry 4, "Multimodal: yes."** This is too vague. Claude Opus 5.6 takes in text and images and produces text only, which serves vision-heavy workflows and computer use as well as large-scale refactoring and complex systems engineering.